**Incident review: the session that started a container and did nothing**

*System:* self-hosted sandboxes for Claude Managed Agents (beta, header `managed-agents-2026-04-01`), one container per session, with a TypeScript SDK worker inside each container.

*What happened.* After an image rebuild, new sandboxes exited at startup without running any tool calls, and the error message named the environment key. The on-call engineer proposed adding that key to the container's environment.

*Why the proposal was rejected.* The deployment uses two credentials with very different reach. The work item's `secret` is issued by Anthropic for a single session. The environment key gives access to every session in the environment. Commands that the agent runs can read the worker's environment variables, so a key placed in one container would be readable by that session's agent.

*Diagnosis.* This error has two possible causes. Either the worker has neither a usable secret nor an environment key, or the worker is too old to run on the secret alone. The team checked both:

1. `ANTHROPIC_WORK_SECRET`, the variable through which a worker in a per-session sandbox receives the secret, was being set for the container. The engineer confirmed this without writing the value to a log.
2. The rebuilt image had picked up a TypeScript SDK release earlier than 0.125.0.

An SDK worker can run with only the secret from TypeScript SDK 0.125.0, Python SDK 1.5.0, or Go SDK 1.72.0 onward. Anything older exits with the same error.

*Resolution.* The image was rebuilt with a TypeScript SDK at or above 0.125.0, and the environment key stayed on the host.

*Follow-up rules.* Each secret goes only into the sandbox for its own session and is never logged. When this error appears, the responder checks the worker version and the secret's delivery and does not add the key.